Two weeks are blocked out on the roadmap of a crossword-clue generator for "rewrite integration". The app runs on `claude-haiku-4-5-20251001`, the team wants to move to `claude-opus-5-6`, and the lead assumes that a different model family is reached through a different interface.

No second interface is needed. Claude Platform's Messages API has exactly one support status, "Available", and it covers all models. Both models are called through `messages.create` in the Python SDK, with the choice made in `model`:

```python
import anthropic

message = anthropic.Anthropic().messages.create(
    model="claude-opus-5-6",
    max_tokens=1024,
    messages=[{"role": "user", "content": "Write a crossword clue for LANTERN."}],
)
print(message)
```

One check still belongs on the roadmap. Requests should omit `temperature`, `top_p`, and `top_k`, because starting with API version `2026-10-21`, sending any of them returns a 400 error on every model. Prompting guides Claude's output instead.